PocketSmith Complete Access is not the only version of PocketSmith's connector for Claude. It gives Claude full access to a user's data in the PocketSmith personal finance software, including tools that create and delete records. Its Claude marketplace listing notes that a read-only version of the connector is also available, intended for users who don't want Claude ever to modify their PocketSmith data.